Piano teacher Lucia wants to hand a student some sheet music during a video lesson, watch a bar fill as it uploads, and stop it if she picked the wrong piece.

Her app uses the Zoom Video SDK for Web, where the chat client's `sendFile(file, userId)` sends a file to a specific user. Awaiting it returns a function, and calling that function cancels the upload. The Zoom plugin for Claude pairs it with a progress listener:

```javascript
const file = document.getElementById('fileInput').files[0];
const userId = 12345;
const cancelFn = await chatClient.sendFile(file, userId);
// To cancel upload
// cancelFn();

client.on('chat-file-upload-progress', (payload) => {
  const { fileName, progress, status, fileSize } = payload;
  console.log(`Upload ${fileName}: ${progress}%`);
});
```

The `chat-file-upload-progress` event carries `fileName`, `fileSize`, `progress` as a percentage, and `status`, with values such as `'success'` or `'fail'`. The plugin's example also wraps `sendFile` in `try`/`catch` to log failed uploads.